**Q: Can I read an MCP tunnel in Terraform with my regular Anthropic API key?**

No. For the `anthropic_beta_tunnel` data source in the Anthropic Terraform provider (`anthropics/anthropic`), the API turns down API keys, and it also turns down logins made with `ant auth login`. The credential it accepts is a workload identity federation token, and that token must carry one of two scopes: `workspace:manage_tunnels` or `org:admin`. Either scope is enough. The data source represents an MCP tunnel, the path that lets Anthropic reach MCP servers inside a private network, so configurations that use it need to run with such a token.